`include_system_cas`, nested under `upstream.tls`, is a setting of `mcp-proxy` in the Claude Enterprise MCP tunnel stack, and it defaults to `false`. With the value `true`, the proxy trusts public certificate authorities (CAs) for `https://` routes, along with any CA that was added to the image. An `https://` route can't go without a trust setting: it needs `include_system_cas: true` or a mounted CA bundle named in `upstream.tls.ca_file`.